Every container that runs commands for a subtitle-timing agent gets wiped as soon as the job ends. Its developer assumed this cleanup erased the whole run, and is surprised that last month's conversations with the agent still exist.

The tool runs on self-hosted sandboxes in Claude Managed Agents (beta, header `managed-agents-2026-04-01`). In that setup, a worker on the developer's infrastructure executes tool calls, but Claude runs on Anthropic's side and receives the tool inputs and outputs there. Destroying a container clears the place where commands ran, and it is a separate action from deleting a transcript.

Sessions are stateful resources, and their transcripts persist until you delete them. A cleanup routine meant to remove old subtitle runs therefore needs its own step that deletes the transcripts, alongside the step that tears down containers.